**Toolset-wide defaults in a Managed Agents agent**

Alongside its per-tool `configs`, the agent toolset has one default for whether tools are enabled and one default permission policy. After a call to the beta Claude API endpoint `POST /v1/agents` (with `anthropic-beta: managed-agents-2026-04-01`), the response reports these defaults in resolved form as `enabled`, a boolean, and `permission_policy`. Both are grouped in an object on the `tools` entry whose `type` is `agent_toolset_20260401`, and that object is `default_config`.